**Q: I'm poking around Anthropic's knowledge-work-plugins repo and heard the Zoom plugin has something on recording sessions from a Windows app. Where is it, and does Zoom have an official sample to compare against?**

The partner-built Zoom plugin in the `anthropics/knowledge-work-plugins` GitHub repository has a Windows Video SDK example at `skills/video-sdk/windows/examples/cloud-recording.md`, inside the `partner-built/zoom-plugin` directory. It contains C++ code for controlling cloud recording in Zoom Video SDK sessions, built around a class called `RecordingManager`.

As the official sample, that file names `VSDK_CloudRecording`, which is in Zoom's own GitHub repository `videosdk-windows-rawdata-sample` (https://github.com/zoom/videosdk-windows-rawdata-sample).